**At what level does Claude Platform on AWS group my consumption and resources: account, region, something else? And which tool shows what for billing?**

The grouping unit is the workspace. Usage, quotas, cost, files, batches, and Skills all roll up by workspace, and because every workspace is bound to one AWS region, the Claude Console gives you per-region breakdowns. For money, three places share the work. The Console's **Cost** page breaks costs down by model and by workspace. AWS Cost Explorer shows the aggregated Claude Consumption Unit (CCU) line item. AWS Marketplace manages invoicing. Go to the **Cost** page when you need to know which model or workspace the spend came from, and to the AWS tools for the aggregate and the invoice.